By the time the alert reaches the team chat, Claude has already answered. A developer at an online furniture retailer built a script that reads past Claude Enterprise conversations through the Compliance API and flags any that break a house rule on which topics belong in which project. Polling more often shortens the delay but never removes it.

The delay comes from when each feature acts. The Compliance API works after the fact, so it reports what already occurred. Inference hooks work inline, before inference runs. When a user submits a prompt, Anthropic sends the transcript to the organization's AI security server, an HTTPS service the retailer or its vendor operates, and waits for a verdict, 5 seconds by default. A denied request never reaches the model. Inference hooks are available only to Claude Enterprise organizations, and not on Amazon Bedrock or Google Cloud.